Given an acceptable server URL, `cma-server-admin login` opens the identity provider's sign-in page in a browser and then writes an `ant` CLI profile called `cma-server`. It is the developer's terminal login for a self-hosted Claude Managed Agents server:

```bash
./cma-server-admin login https://cma.example.com
```

An acceptable URL uses `https://`. Plain `http://` is allowed only when the host is `localhost`, `127.0.0.1`, or `::1`. The command is run from the top of the extracted archive.